# How the MCP Specification Release Cycle Is Structured

The Model Context Protocol (MCP) specification follows a fixed rhythm. A new release appears every six months, generally on the last Tuesday of March and the last Tuesday of September. The date doubles as the version name: each specification version is identified by the day it was released, written in `YYYY-MM-DD` format.

Although releases are half a year apart, the work behind each one lasts eight months. The two figures fit together because cycles overlap. Planning for the following release starts 2 months before the current release is published, so for those two months one version is being stabilized while the next is being planned.

Two milestones mark the opening phase of an MCP cycle:

- **Planning begins, 8 months before release.** The Core Maintainers propose a roadmap and gather feedback on it from maintainers and working groups.
- **Core Maintainer review opens, 6 months before release.** Priorities are published, and scheduled reviews of SEPs (proposals for the MCP specification) get under way.

These intervals, like all MCP milestone intervals, are counted in calendar months. They describe the shape of every cycle, but they are not the dates themselves. At the start of planning, the release managers publish the exact milestone dates for that release on the releases page at https://voting.modelcontextprotocol.io/p/releases. A SEP author or SDK maintainer who needs a deadline for a specific release should read it there, especially since the last-Tuesday pattern is the general rule and not a promise for each release.